**The tool list is fixed once the runner is built, right?**

*I've been creating a new Go runner every time I want Claude to gain or lose a tool.*

That isn't necessary. The beta tool runner in the Claude API's Go SDK (`BetaToolRunner`) can change its tools mid-run: `AddTools(tool)` adds one and `RemoveTools(tool)` takes one away. A support bot, for example, could start with a lookup tool and receive a refund tool later in the same run.

Both methods have a prerequisite. Put `anthropic.AnthropicBetaInlineTools2026_09_15` in `Betas`, the field that names the beta features in use. That constant is specific to changing tools; history compaction with `CompactBeforeNextTurn` uses a different one, `anthropic.AnthropicBetaCompact2026_09_04`.